**Searching the web from Slack with no domains allowed**

An admin doesn't have to add anything under Domains before Claude Tag can look something up on the web from a Slack channel. The sandbox where Claude works sends nothing new for a search: the request reaches Anthropic the way the session's model traffic already does, so Agent Proxy's rules for outbound requests are not involved. What does the work is Anthropic's built-in web search tool, hosted on Anthropic's servers. Opening a result's URL is a different action, and that host must be allowed.